**I want to see what our admins and members did in Claude Enterprise. I thought audit logs and the Compliance API were totally separate feeds. Do I need to collect them separately?**

You can get both from one place. Audit logs record admin and member actions, meaning who did what and when, and the Compliance API includes those audit log events alongside the conversation record. The two kinds of data still differ. Audit logs are metadata only, with no prompts and no completions, so they can't answer a request for what was said. The Primary Owner enables the Compliance API, which is generally available for Claude chat on Enterprise plans, excluding Public Sector organizations.